Forty demo requests arrived overnight, and Marcus, the only sales development rep on shift, has time to call ten. He needs to know which ones resemble the customers his company serves best, and he must be able to explain his choices to his manager.

The Lusha plugin for Claude offers lead scoring and ICP fit. ICP stands for ideal customer profile, a description of the kind of customer a business wants. The plugin ranks contacts and companies against three things: the user's ICP, the user's sales history and live signals. It also gives the reasoning behind each score.

Marcus asks Claude to rank the overnight leads, reads the reasoning for the top ones and starts calling. Lusha's Claude marketplace listing says this feature lets users "Qualify inbound leads in seconds."